The newsroom at a regional publisher wants Claude to search the web. Luis, the IT administrator who edits roles, granted it to the reporters' role, yet they still can't use it, and he can't change the company-wide switch.

On the Claude Enterprise plan, web search is a capability, meaning one of Claude's built-in features. The organization-level setting acts as a main switch: when a feature is disabled there, no custom role can grant it. Which capabilities are enabled at the organization level is governed separately from custom role admin permissions and remains available only to Owners and Primary Owners. Luis's Identity & Access permission lets him edit roles but doesn't reach that setting.

He should ask an Owner or Primary Owner to turn web search on for the organization. The role grant then decides access for members whose role is set to "Custom."